**Key refused, key restored: two signals**

If a key management service repeatedly turns down a customer-managed encryption key, the organization can learn about it from an event that Anthropic sends. A second event follows when the key is working again. The failure signal is named `external_key.failed`, and the recovery signal is named `external_key.recovered`. Both were added on November 16, 2026 to Claude Platform's organization webhooks, which were in beta at that time.